**Worked example: four exporter setups for one Claude Code rollout**

A platform engineer is adding OpenTelemetry monitoring for Claude Code and tries four setups, each with `CLAUDE_CODE_ENABLE_TELEMETRY=1` exported before running `claude`.

Her first goal is to debug without a backend. She sets `OTEL_METRICS_EXPORTER=console` and `OTEL_METRIC_EXPORT_INTERVAL=1000`, which exports metrics to the console every second.

Next she wants console output and OTLP export at the same time. Listing both exporters, separated by a comma, does that:

```bash
export CLAUDE_CODE_ENABLE_TELEMETRY=1
export OTEL_METRICS_EXPORTER=console,otlp
export OTEL_EXPORTER_OTLP_PROTOCOL=http/json
```

One team already runs Prometheus, so for them she sets `OTEL_METRICS_EXPORTER=prometheus` and points the scraper at `http://localhost:9464/metrics`. That team also uses a self-hosted environment, where the session binds port 9464 only when the runner is at its default capacity of one. Their runner has a higher capacity, so she scrapes the runner's own `/metrics` endpoint, which re-exposes session counters and gauges.

The remaining teams keep metrics and logs in different backends. She enables both exporters with `OTEL_METRICS_EXPORTER=otlp` and `OTEL_LOGS_EXPORTER=otlp`, then gives each signal its own protocol and endpoint:

```bash
export OTEL_EXPORTER_OTLP_METRICS_PROTOCOL=http/protobuf
export OTEL_EXPORTER_OTLP_METRICS_ENDPOINT=http://metrics.example.com:4318/v1/metrics
export OTEL_EXPORTER_OTLP_LOGS_PROTOCOL=grpc
export OTEL_EXPORTER_OTLP_LOGS_ENDPOINT=http://logs.example.com:4317
```

Metrics now travel over `http/protobuf` to one host, while events and logs travel over `grpc` to another. Before production use, she resets the shortened debugging interval.